"Active (verification required)" is the lifecycle status that Anthropic gives Claude Mythos 5.1. The parenthetical means that only organizations verified through Anthropic's verification programs can use the model. Its release took place on September 1, 2026. Retirement is stated as a lower bound, "not sooner than September 1, 2027", which falls one year after release and is not a fixed shutdown date.